Wanting a quick trial, a marketing agency's office manager saves a small script to her Windows desktop folder and points Claude Desktop at it so that a campaign budget shows above the message box. Nothing shows. In `main.log`, found in the logs directory on her device, a search for `sessionStatusLine` turns up an entry containing `was not run`.

The feature is the status line in Claude Desktop on third-party (3P), which displays the first line printed by an installed program. A `was not run` entry states its cause, such as a folder that users can write to or a Windows path outside `Program Files`, and that cause is what needs fixing. On Windows, Claude Desktop runs the program only from under `Program Files` or `Program Files (x86)` on the drive where Windows is installed. She has the script moved there, updates the key's `command` path, and restarts Claude Desktop.